The Inventory Reconciliation tab of the TRES Finance Ledger Reconciliation report flags inventory discrepancies: any asset whose Check (T) or Check ($) is non-zero has one. The tres-report-analyzer playbook for Claude Code has Claude count those assets, report how many pass and how many fail, and name the top 3 failing assets by absolute check amount. An Inventory Reconciliation tab with the same structure also appears in the Cost Basis Roll Forward report, where Claude counts pass and fail by asset.